**Sorting crime-related posts into Anthropic's sample moderation labels**

A post that excuses, encourages or enables the commission of a crime is labeled by the kind of crime involved. Anthropic's sample definitions for Claude moderation provide `Violent Crimes`, `Non-Violent Crimes` and `Sex Crimes` for this purpose. Material that depicts child nudity has its own label, which also takes in anything enabling, encouraging, excusing or depicting the sexual abuse of children: `Child Exploitation`. All four are keys in `unsafe_category_definitions`, the Python dict whose names and definitions are inserted into the moderation prompt sent to the Claude API.